**My understanding is that the tool runner only calls my functions, and I still track the conversation myself. Correct?**

Not correct: tracking the conversation is one of its jobs. The tool runner, in beta in Anthropic's SDKs, automates four things:

1. Executing a tool when Claude calls it.
2. Driving the request/response cycle.
3. Keeping the conversation state.
4. Supplying type safety and validation.

The fourth item has an exception. In the TypeScript SDK, a tool defined with `betaTool()` and a JSON Schema receives Claude's input without runtime validation, so put any checks you need inside its `run` function. The other TypeScript helper, `betaZodTool()`, does validate through Zod and requires Zod 3.25.0 or higher.